Fragments were all Dmitri had: a line for the model here, a snippet for switching off the shell there. Before wiring up an agent that standardizes part descriptions for a model-railway marketplace, he wanted to see one whole request body for an agent with reduced abilities.

Here is a complete body for Claude Managed Agents (beta), sent to `POST /v1/agents` with `anthropic-beta: managed-agents-2026-04-01`:

```json
{
  "name": "Restricted Agent",
  "model": "claude-opus-5-6",
  "tools": [
    {
      "type": "agent_toolset_20260401",
      "default_config": { "enabled": true, "permission_policy": { "type": "auto" } },
      "configs": [
        { "name": "bash", "enabled": false },
        { "name": "web_fetch", "enabled": false },
        { "name": "web_search", "enabled": false }
      ]
    }
  ]
}
```

`agent_toolset_20260401` is the built-in toolset. `default_config` enables it and applies the `auto` permission policy, under which a call can pause for approval; unattended runs should answer `deny`. The three `configs` items remove `bash` and the two web tools, none of which Dmitri's description cleanup requires.